A `tool_result` block, which returns a tool's output to Claude in the Messages API, should never be followed immediately by a text block. Trailing text sets a pattern of user input after every tool use. Claude follows that pattern by ending its turn, which can yield an empty response with `stop_reason: "end_turn"`. The correct user message holds only the result, as in this Python dictionary:

```python
{
    "role": "user",
    "content": [
        {"type": "tool_result", "tool_use_id": "toolu_123", "content": "6912"}
    ],
}
```